**Which reports can Claude pull from QuickBooks?**

With the Intuit QuickBooks plugin, Claude can run QuickBooks Online reports, and the plugin's marketplace listing names several: P&L (profit and loss), balance sheet, cash flow, and A/R and A/P aging. A/R is accounts receivable, the money owed to the business, and A/P is accounts payable, the money the business owes. An aging report groups those amounts by how long they have been outstanding. The listing introduces these with "reports like," so it offers them as examples and does not present them as a complete list.